The `task_budget` object, placed in `output_config` for the Claude API's beta task budgets feature, has three fields. `type` is always `"tokens"`. `total` is the number of tokens Claude can spend across the agentic loop, counting thinking, tool calls, tool results and output. `remaining` is optional and holds the budget remainder carried over from a prior request; when omitted, it defaults to `total`. A minimal object looks like this:

```json
{ "type": "tokens", "total": 64000 }
```